**Q: Claude for Government's OIDC form wants four endpoint values. We use Microsoft Entra. Can I type them from memory, or is there an authoritative place to get them?**

Copy them rather than typing them. The **Authorization URL**, **Token URL**, **Issuer** and **JWKS URL** fields hold your identity provider's OpenID Connect endpoints, and they should match the provider's OpenID Connect discovery document exactly. That document's address ends in:

```
/.well-known/openid-configuration
```

With Microsoft Entra, check that the Issuer ends in `/v2.0`. You enter these on the Identity and access page along with the **Client ID** and **Client secret**. Saving takes effect at once for everyone, so select **Test sign-in** afterward to check the connection.